Lena practices alone and has just answered questions about her caseload, fees and office systems in Anthropic's litigation-legal plugin from claude-for-legal. Then Claude starts asking for her theory of a case and a brief she is proud of, and she suspects it has mistaken her for someone at a firm.

It has not. In the `/cold-start-interview` skill, which builds the plugin's practice profile, the firm-associate path runs for both the `firm-associate` and `solo` roles. After Section S3 (Office management and landscape), solo users continue straight into it. The skill's reason is that solo practitioners write briefs, build chronologies and prep depositions as firm associates do, so the case-theory work and the seed-brief work apply to them. The seed brief is a prior brief in the lawyer's own style that Claude learns from.